**Q: I'm new to the Claude API and want Claude Sonnet 5.6 to think less. I tried turning thinking off and got `"thinking.type.disabled" is not supported for this model`. What should I be using?**

Use the effort setting. Claude Opus 5.6, Claude Sonnet 5.6 and Claude Opus 5.5 return that 400 when a request contains `thinking: {type: "disabled"}` or `budget_tokens`. Remove `thinking` from the request and control how deeply the model thinks through `output_config.effort`, which defaults to `medium` on these three models. This request fragment spells out the default, and you change that value to adjust depth:

```json
{ "output_config": { "effort": "medium" } }
```